# The Claude sidebar in Google Docs, Sheets, and Slides

Claude for Google Workspace is an extension, in beta for Pro, Max, Ultra, Team, and Enterprise plans, that places a Claude sidebar beside an open Google Docs, Sheets, or Slides file. Besides the message box, the sidebar holds several controls that determine what Claude works with.

**Model picker.** This control sets which Claude model handles the conversation.

**Connectors.** The + menu lists the connectors that your organization has enabled in Claude. The menu lets you use existing connectors only. A new connector has to be added at claude.ai.

**Files and images.** Reference material can be attached to a message, and Claude reads it alongside the open file. Three limits apply: 20 files per message, 30 MB per document, and 10 MB per image. A 12 MB image is therefore too large, while a 12 MB document fits.

**Web search.** The toggle labeled "Search the web" lets Claude look things up. It starts in the off position, so switch it on when a task depends on outside information.

**Chat history.** Each file has its own conversation history, which is stored locally in your browser and returns when you reopen Claude in that same file. Because the history lives in the browser, it does not sync across devices or browsers: a conversation begun on a laptop will not appear on a desktop computer. A copy of the file also starts fresh, without the original's conversations. To remove saved history, clear it from Settings in the sidebar.